An agent that summarizes city council meetings sometimes opens enormous transcript pages, and a single read takes up a large share of its context. The developer is considering a proxy that trims pages before the agent sees them.

Claude Managed Agents has a setting for this on the `web_fetch` tool. `max_content_tokens` is a positive integer that caps how much fetched text content enters the agent's context. It goes on the tool's entry in `configs`:

```json
{
  "type": "agent_toolset_20260401",
  "configs": [
    { "type": "web_fetch", "name": "web_fetch", "enabled": true,
      "max_content_tokens": 50000 }
  ]
}
```

The cap covers text only. Binary content such as PDFs is not capped, so council minutes published as PDF files are unaffected by this number. The setting applies to `web_fetch` and is not a `web_search` option.